**The basic custom tool loop in Claude Managed Agents: known gaps**

In Claude Managed Agents (beta), the basic custom tool loop reads a session's event stream and answers each `agent.custom_tool_use` event according to its `evaluated_permission` value. That loop has three gaps. It doesn't handle dropped streams or restarts. It leaves confirmations for built-in tools and MCP tools unanswered. It also runs the tool even if the call closes while someone is approving it, for example after an interrupt or another client's denial. For production code in Python, TypeScript, or Go, consider the SDK's tool runners, which reconnect for you.